**What to store after sending an invitation**

Aiko is designing a database table for her agency's staffing dashboard. Managers want to see who was asked to join the Anthropic organization, when, and how long the offer stays open.

The Claude API's Create Invite endpoint, `POST /v1/organizations/invites`, returns an `OrganizationInvite` object that holds those details:

- `type` is always `"invite"`, and `id` identifies the invite.
- `email` and `role` describe the invited user.
- `status` gives the invite's state.
- `created_by` records the sender, or is null if the sender isn't recorded.
- `rbac_group_ids` lists the groups to assign on acceptance in Claude Enterprise organizations, and is `[]` when there are none.
- `invited_at`, `expires_at` and `accepted_at` are RFC 3339 datetime strings, such as `"2024-11-20T23:58:27.427722Z"`.

Because `accepted_at` can be null, Aiko makes that column nullable. She uses `expires_at` to show managers the deadline.